Consider a ticket classifier that sends Claude the same instructions and dozens of labeled examples ahead of each new ticket. Processing that unchanged opening on every call adds latency and cost. The same waste appears in long back-and-forth conversations and in prompts loaded with background material. The Claude API can pick up from a cached copy of the shared prefix instead of working through it again, and the feature that does this is prompt caching.